Sandboxes in a Kubernetes install of Claude Managed Agents trust the dispatcher through a single self-signed P-256 certificate, valid for 825 days, with no separate CA. Both its CN and its `subjectAltName` carry the dispatcher's in-namespace Service address, `cma-dispatcher.cma.svc` for the namespace `cma`:

```sh
openssl req -x509 -newkey ec -pkeyopt ec_paramgen_curve:P-256 -nodes -days 825 \
  -subj "/CN=cma-dispatcher.cma.svc" \
  -addext "subjectAltName=DNS:cma-dispatcher.cma.svc" \
  -keyout tls.key -out tls.crt
```

The certificate and key go into the TLS Secret `cma-dispatcher-tls`, and `tls.crt` alone goes in as `ca.crt` in the ConfigMap `cma-dispatcher-ca`.